A recruiting tool keeps a local copy of each agent session's settings. After a recruiter edits one setting, the local copy loses most of its fields, and the agent carries on with its current turn as before.

Both symptoms match how `session.updated` works in Claude Managed Agents (beta). The event is emitted when a session update request changed at least one field, and it includes only the fields that changed. The tool was overwriting its full record with that partial one. It should merge the changed fields into the existing copy.

Timing explains the second symptom: session updates apply on the next turn. A change made while the agent is in the middle of a turn does not alter that turn, so the interface can tell the recruiter that the edit takes effect on the following one.